# How to Put a Connect URL in Front of Third-Party OAuth in MCP

Use this pattern when your Model Context Protocol (MCP) server is accessible via the web and runs a third-party authorization code flow through URL mode elicitation, the mode in which a server directs the user to an external URL. Under the 2026-07-28 specification, your server **MUST** ensure that the end-user who started the elicitation from the MCP client is also the one who finishes the authorization flow. The steps below are a common, non-normative way to comply; other approaches are valid, and the best choice depends on your implementation.

**1. Elicit a page that you control.** Give the client a "connect URL" on your own server rather than the third-party authorization endpoint:

```
https://mcp.example.com/connect?...
```

**2. Identify the visitor.** Servers typically use the MCP authorization server for this, through a session cookie or an equivalent in the browser. Check that the visitor has a valid session cookie.

**3. Match the visitor to the request.** The cookie has to belong to the user who was using the MCP client when the elicitation was generated. One way to check is to compare the subject in the cookie with the authoritative subject, the `sub` claim, from your MCP server's authorization server.

**4. Send the user onward after the match.** Once the page has confirmed the same user, it can send the browser to the third party, where a normal OAuth flow completes:

```
https://example.com/authorize?...
```

**5. Test against tampering.** In every implementation, the mechanism that determines the user's identity **MUST** be resilient to attacks in which an attacker can modify the elicitation URL. Review your connect route with an altered link in mind.